The `backend/` and `frontend/` workspaces in the Canopy build plan (from Anthropic's archived riv2025-long-horizon-coding-agent-demo repository) both draw on `@canopy/shared`, the package holding the API contract. The backend has handler files for projects, issues, sprints, boards, comments and search, with schemas imported from `@canopy/shared` for validation. Its `lib/db.ts` contains the DynamoDB client and table helpers, and `index.ts` is the Lambda entry point, acting as router. In the frontend, `api/client.ts` is a typed fetch wrapper built on the shared endpoints; React Query hooks wrap it, and the UI components consume those hooks.